**Worked example: auditing one step of a cookbook notebook**

A reviewer applies the cookbook-audit skill from the anthropics/claude-cookbooks repository, which scores Anthropic Cookbook notebooks on a rubric. The step under review in this example has no header. It begins directly with a code block, prints pages of debug statements, and ends with a single ten-sentence paragraph full of undefined terms.

**Structure.** The skill requires main content to be organized by logical steps or phases. Each one needs a clear header, text before the code on what is about to be done, the code, text after the code on what was learned, and expected outputs where relevant. Callouts on why it works, when to use it and its limitations are optional. The reviewer asks for a header and an introductory explanation.

**Code.** Every code block should be preceded by explanatory text. Comments should explain why and not what, with meaningful variable names in the code. The reviewer also confirms that the notebook defines `MODEL` as a constant at the top and uses `dotenv.load_dotenv()` instead of `os.environ`.

**Output.** Verbose debug statements count as extraneous and are removed with `%%capture`, as are pip install logs (always) and lengthy stack traces, unless the trace demonstrates error handling. The reviewer asks the author to keep the API response that demonstrates the functionality, since such responses and examples of successful execution should be shown.

**Prose.** The skill calls for clear, concise explanations, prefers the active voice, and wants paragraphs of 3-5 sentences with no undefined jargon. The reviewer recommends splitting the long paragraph and defining its terms.